Database keys can stand in for files, and so can a directory set aside for each user: the handler that an application writes for Claude's persistent memory decides what real storage a requested path resolves to. That handler also has a security duty, path traversal protection, which means refusing any operation that reaches outside the permitted directory. In the Claude API memory tool, available on Claude 4 and later models, both the mapped prefix and the permitted directory are `/memories`.